**Error code reference: `tag_value_not_on_list` (`400`)**

Receiving `tag_value_not_on_list` from the Claude Admin API's project tags endpoints (beta) means two things hold at once: the tag key accepts only values on its list, and the value you sent isn't active on that list. The remedy depends on the value's state. A value that isn't on the list can be added. A value that is archived has to be restored by an owner.